Why would a Claude Admin API script manage to invite members yet fail to delete a telemetry destination with the same key? One likely answer is ownership. Three groups of sensitive actions can't be done with a key that has no user or service account behind it: workspace External Storage or human review settings, changes to OpenTelemetry destinations and their workspace coverage, and the Google Cloud `data_controls` requests. The credential with no such owner is the Console Admin API key, and the setting **Allow API keys to perform sensitive actions** does not open those three groups to it.